A maintainer of a small tutorial repository finds herself typing the same long instructions to Claude every time a contributor opens a pull request. She wants one short command that takes a number and handles the whole review.

The anthropics/claude-cookbooks repository on GitHub contains a working example of this. It includes a slash command file, `.claude/commands/review-pr.md`, whose frontmatter description reads "Review an open pull request and optionally post the review to GitHub". The word "optionally" matters, because the command asks the user before posting anything.

The command has a single input, `$ARGUMENTS`, which holds the PR number or URL to review. That value is then reused in the GitHub CLI calls inside the command, for example:

```
gh pr checkout $ARGUMENTS
```

She can therefore supply either the number of the pull request or its full link.